**Date-window mismatch and duplicate key compared**

Among the eight mismatch classes that the Claude for Manufacturing plugin's data-consolidate skill uses to explain join failures, the last two describe quite different troubles.

**What each looks like.** A date-window mismatch (Class 7) is a difference in the dates that two data sources cover. In the skill's illustration, the production export runs 1–31 August while the ERP pull runs from 1 August to 3 September, so records in the non-overlapping days cannot be paired with anything. A duplicate key (Class 8) is a key that shows up more than once on a side where it should be unique, such as the same lot number on two different parts or the same production work order appearing twice with different quantities.

**What each means.** Class 7 has one meaning: it is a coverage problem rather than a data problem. Class 8 has three possible meanings:

- a genuine duplicate that needs deleting
- a corrected record that was appended rather than replaced
- two systems using the same number space for different things

**How each is resolved.** The user decides in both classes, but decides different things. For Class 7, the user picks between narrowing the join to the overlapping window and waiting for the next export. For Class 8, the reference states the fix as "None automatic, ever. Never silently pick one." Claude is to surface both rows with their full values so that the user can say which is real. The reference rules out two shortcuts, summing the rows and picking the larger, as both wrong and both invisible after they have been applied.